A boutique owner approves adding a rival label to the ad library but knows only the rival's website address, not where its Facebook page is.

To find the page for `quickdesign spy add`, which registers a brand in QuickDesign's Spy Brands library, the QuickDesign skill has Claude start with the brand's homepage, usually the cheapest route. Claude uses `WebFetch` or the `firecrawl-scrape` skill on the website and looks in the page source or footer for a link of this shape:

```html
<a href="https://www.facebook.com/...">
```

If that fails, Claude runs `WebSearch` for "<brand-name> facebook page" and picks the result whose URL is `facebook.com/<slug>` and whose title matches the brand. It skips personal pages, fan pages and pages that clearly belong to a different entity. Whichever step finds the URL, Claude passes it to `spy add`.